An Anthropic RBAC Role gets `inference_hooks_inspection` only through a permission row of its own, and no blanket mode supplies it. The public-beta Anthropic Terraform provider states this in its `anthropic_rbac_role_permissions` documentation. All the other product-feature entitlements, such as `chat`, can come from one blanket row, although that row leaves out model-access entitlements. The `action` value on such a row is `capability_access_all`.